Each semester, Rafael updates the course catalog that his university's advising bot consults. His draft release checklist begins with clearing out the old catalog, then adding the new one. Students use the bot throughout the day, and he wants no failed answers during the swap.

The catalog is stored in the Files API, the part of the Claude API that stores files, and the bot's requests name it by file ID. Uploaded files can't be edited, so Rafael has to replace it, and his checklist has the order backwards. The correct order is:

1. Upload the new catalog, and save the new file ID.
2. Switch the requests to the new file ID.
3. Delete the old file.

Deletion comes last because a request that still uses the old file ID fails with a 404 error once the old file is gone.